**Release status, platforms and retention in one answer**

*Evaluating Claude Managed Agents. Is it generally available yet, where does it run, and are sessions throwaway like a single request?*

Claude Managed Agents, permission policies included, is in beta under the header `managed-agents-2026-04-01`. The beta is offered on four platforms:

- the Claude API
- Amazon Bedrock, where some behavior differs
- Claude Platform on AWS
- Claude Models on Google Cloud (Anthropic managed)

Sessions aren't throwaway. They are stateful resources, and their transcripts persist until you delete them. Managed Agents isn't eligible for zero data retention (ZDR), with one exception: self-hosted Managed Agents under Legacy ZDR. One of the Bedrock differences concerns defaults: an agent toolset or MCP toolset sent without a permission policy gets `auto`, or `always_ask` where `auto` isn't available.